After a merger, a solar installer runs its residential and commercial divisions as two Claude organizations linked under one parent organization. The developer's configuration file has room for a single credential, which she planned to use when labeling claude.ai projects in both divisions.

One credential isn't enough. For requests to Claude Platform's project tag endpoints (beta, header `ce-project-tags-2026-10-09`), each Claude organization linked under a parent organization needs its own Admin API key. Sharing a parent doesn't remove that requirement.

She changes the configuration to hold two Admin API keys, one for the residential organization and one for the commercial organization. Beside each project ID she records which organization the project belongs to, and the script picks that organization's key for the request. A third linked organization would need a third Admin API key.